When users of a Claude Sonnet 5.6 agent need to follow its work between tool calls, the interface has to draw two kinds of content in arrival order: `text` blocks and any `thinking` blocks that aren't empty. Asking for progress updates in the prompt is an additional option. Thinking blocks hold no text by default, though, so the Messages API request must also opt in. The switch is `display` in the thinking configuration, set to `"summarized"` or, with the `thinking-display-updates-2026-08-18` beta header, to `"updates"`:

```json
"thinking": { "type": "adaptive", "display": "summarized" }
```